A restaurant owner lets a browser assistant compare prices for kitchen supplies. Halfway through, he wonders whether it might go ahead and place the order while he is busy at the stove.

Claude in Chrome is built to stop before sensitive actions. Purchases, financial actions and other one-way doors, meaning steps that cannot be undone, wait for the user. So Claude can gather prices and move through pages, but the purchase itself waits for him.

Anthropic also recommends reviewing those prompts carefully when they appear, and it advises against using Claude in Chrome for financial transactions in the first place, since its protections are not foolproof.